Files API uploads serve as one of three image sources for Claude vision, the feature that lets Claude take images as input. A single upload yields a `file_id`, and any number of later messages can name that identifier instead of resending base64 data. Two situations call for it: an image will be used repeatedly, or the developer wants to avoid encoding overhead. It is not an option on Amazon Bedrock or Claude Models on Google Cloud (Google managed), both of which are restricted to base64 sources.